**How to report results after creating exchange accounts in Tres Finance**

In the TRES Finance plugin for Claude Code, the tres-wallets-upload skill ends its exchange flow at step EX-6, where Claude sends the queued accounts to the TRES MCP server with this mutation:

```graphql
mutation UpdateBatchInternalAccounts($internalAccounts: [InternalAccountInput]) {
  updateBatchInternalAccounts(internalAccounts: $internalAccounts) {
    internalAccounts {
      id
      name
      identifier
      parentPlatform
      status
    }
    validationResults {
      iaIdentifier
      validationResult {
        issueType
        errorMessage
      }
    }
  }
}
```

The skill gives Claude three instructions for handling the response:

1. Report the outcome account by account, stating success or failure for each one, even though the accounts are processed in a single batch call where possible.
2. For every failure, surface `issueType` and `errorMessage`. Both fields sit under `validationResult`, inside the `validationResults` part of the response.
3. Offer to retry the accounts that failed.

The skill's recovery table adds detail according to the kind of problem. An error returned by the MCP mutation is shown per wallet, together with an offer to retry. Rejected exchange credentials call for a different next step: Claude displays the validation error and prompts the user to re-enter the credentials.

One situation in the same table is not a failure at all. A wallet that already exists in Tres is marked with a yellow warning, and Claude is told to proceed, as the API will update the existing wallet.

With a queue holding My Binance Account (BINANCE_EXCHANGE) and Kraken Main (KRAKEN), for example, a rejection of only the Kraken credentials would be reported as one success and one failure, followed by a request for the Kraken credentials again.